**Confirming that a deletion went through**

A QA tester is writing a check for a tool that removes documents from Claude projects. How can the test tell that the removal succeeded, and that it hit the intended document? The Claude Compliance API answers a project document deletion with a `DocumentDeleteResponse` object, and two of its fields settle both questions. The `type` field is the constant string `"claude_project_document_deleted"`, which confirms deletion. The `claude_project_document_id` field is the ID of the project document that was deleted.

With the parsed reply to `DELETE /v1/compliance/apps/projects/documents/{document_id}` in `resp`, and the requested ID in `document_id`, the test reads:

```python
assert resp["type"] == "claude_project_document_deleted"
assert resp["claude_project_document_id"] == document_id
```